Before his team adopts a slide-making add-on for Claude, an operations lead at a marketing agency is asked to write a short comparison of the options. One marketplace entry carries a bold line about being the best rated, and he needs to decide how to report it.

The entry is Plus AI MCP, a plugin on the Claude marketplace for creating and editing PowerPoint presentations with Plus AI directly from Claude. Its tagline reads "Highest-rated MCP for professional presentation makers." That wording is the listing's own claim about the plugin, so the accurate way to report it is with attribution: the Plus AI MCP listing calls itself the highest-rated MCP for professional presentation makers. He can record the listed capabilities separately, such as creating native PPTX presentations, using custom templates and exporting PDF files.